A backend developer named Ayesha spends most of her day in Claude Code. Every time she edits her team's Terraform-compatible configuration files, she leaves that session to preview the changes, roll them out, or clean up a test environment. She would like to stop switching back and forth.

The Turf plugin from the Claude marketplace covers those three jobs. Turf is a self-hosted, autonomous infrastructure-as-code tool built on OpenTofu, and its listing says: "Plan, apply and destroy your Terraform-compatible configurations from Claude Code." A plan is the set of changes to be made, applying carries it out, and destroying removes what a configuration manages. To deploy or update a configuration directory, Ayesha types `/turf:up`. To tear down everything that directory manages, she types `/turf:destroy`.